**One refused question crashed my whole eval loop. Best practice?**

Isolate each question with try/except. In a benchmark run over many questions on the Messages API, a single `stop_reason="refusal"` or unrecoverable error should score that one question as zero, not abort the run. In the Claude Cookbook's Python agentic search harness, `sample()` runs one question to completion and raises a `RuntimeError` on any stop reason other than `end_turn`, `pause_turn` or `max_tokens`, so a refusal surfaces as an exception you can catch:

```python
scores = []
for q in SAMPLE_QUESTIONS:
    try:
        r = sample(q["problem"])
        g = grade_response(client, GRADER_MODEL, q, r["text"])
        scores.append(g["f1"])
    except Exception:
        scores.append(0.0)
```

`grade_response` is the harness's F1 grading helper, and `GRADER_MODEL` names the judge model.